**Q: I found a plugin called mcp-server-dev in Anthropic's repo and it has several skills. Which one do I start with?**

Start with `build-mcp-server` (version 0.1.0). It belongs to the mcp-server-dev plugin in Anthropic's claude-plugins-official GitHub repository and is the entry point for developing a Model Context Protocol (MCP) server. The skill has Claude question you about your use case, then determine the deployment model: remote HTTP, MCPB (a local server packaged with its runtime), or local stdio. After that it picks a tool-design pattern and hands off to specialized skills where needed. The plugin's other two skills are `build-mcp-app`, for interactive UI widgets rendered in chat, and `build-mcpb`, for packaging a local stdio server.